**Q: What does `daytona_webhook.py` actually do?**

It is the orchestrator of the Daytona self-hosted sandbox demo in anthropics/claude-quickstarts, written as a FastAPI app. When Anthropic sends the `session.status_run_started` webhook, the app first verifies the delivery with `client.beta.webhooks.unwrap()`. It then drains the work queue of the self-hosted environment, where managed-agent sessions wait to be claimed, using the SDK's poller:

```python
client.beta.environments.work.poller(drain=True, auto_stop=False)
```

For every session that it claims, the app does three things: it creates a Daytona sandbox, uploads `sandbox_runner.py` into it, and starts that runner. The result is one Daytona sandbox per session.